**Six roles compared: who uses the claude-for-legal IP Counsel Plugin, and for what**

The README of the IP Counsel Plugin (`ip-legal`), in Anthropic's claude-for-legal repository, names six roles. FTO means freedom to operate and OSS means open source software.

| Role | Primary workflows |
|---|---|
| In-house IP counsel | Enforcement decisions, clause review, portfolio oversight, FTO triage |
| IP paralegal or specialist | Portfolio and renewal tracking, clearance first passes, matter intake |
| Brand protection manager | Cease-and-desists, DMCA takedowns, watch-service follow-up |
| IP prosecutor (trademark or copyright) | Clearance, clause review, portfolio maintenance, but not patent claim drafting |
| Law firm IP associate | Matter workspaces per client, clearance and FTO triage, clause review |
| Legal ops managing an IP portfolio | Registration tracker, renewal deadlines, OSS compliance checks |

Several workflows recur across the rows, and commands exist for them.

Clause review appears for in-house counsel, prosecutors and associates. `/ip-legal:ip-clause-review [file]` examines assignment, license grant, IP indemnity and OSS reps in an agreement.

Clearance is listed for paralegals, prosecutors and associates. `/ip-legal:clearance [mark]` performs a first-pass knockout and confusion analysis, and an attorney still signs off. FTO triage, listed for in-house counsel and associates, runs through `/ip-legal:fto-triage [product / claim scope]`, which surfaces blocking references for an attorney to review.

Portfolio work spans four roles. `/ip-legal:portfolio` is the registration and renewal tracker, showing what's due, what's filed and what needs action.

Two workflows appear in a single row each. OSS compliance checks sit with legal ops, and `/ip-legal:oss-review [repo / file list]` looks at copyleft obligations, attribution and license compatibility. Per-client workspaces sit with the law firm associate, and `/ip-legal:matter-workspace` offers new, list, switch, close and none, for multi-client private practice only.